**I want to dictate to Claude on my Mac, but I actually use Caps Lock for typing. Can voice input go on a different key?**

Yes. Voice dictation belongs to quick entry, the Claude Desktop feature on Mac for reaching Claude from any app, and its key is configurable. Open **Settings > Desktop app** (or **Settings > System**, under **This computer**, in the older Settings layout) and click the dropdown next to **Voice shortcut**. It lets you enable Caps Lock for voice input, set a custom keyboard shortcut, or disable the shortcut entirely. Since the Caps Lock option takes over that key, the custom shortcut is the choice for you. Voice dictation requires macOS 14 or later.